**Q: Are Claude Cowork scheduled tasks a stripped-down version of normal tasks? I want one to search Slack and also pull my spending from Personal Finance.**

They aren't stripped down, with one exception that affects you. A scheduled task, which Claude runs automatically on a cadence you set, has the same capabilities as a regular Claude Cowork task, including your connected tools, skills, and installed plugins. It can search Slack, query files, run web research, and generate reports using the connectors and plugins you've set up in Cowork. The Slack half of your plan works, then. The spending half doesn't: scheduled tasks can't use the accounts you've linked in Personal Finance.